No hard delete exists for a workspace on Claude Platform on AWS; archiving is the only option offered. That affects IAM guardrails, because a principal covered by a denial of `aws-external-anthropic:Delete*` is not thereby blocked from calling `POST /v1/organizations/workspaces/{id}/archive`, the route authorized by `ArchiveWorkspace`. A `Deny` statement that closes every write route under `/v1/organizations/workspaces` lists these actions:

```text
aws-external-anthropic:CreateWorkspace
aws-external-anthropic:UpdateWorkspace
aws-external-anthropic:ArchiveWorkspace
```